**An attached image has no name or text in an Inference hooks prompt frame**

An image attached to a conversation reaches a Claude Enterprise Inference hooks server with `null` for both its file name and its text, and the prompt frame carries none of its bytes. Other attachments can offer more: a document's extracted text, the transcript of an audio file, or metadata for a link, whenever that is available. All of them use one block type, `attachment`, whose fields are `file_name`, `media_type`, `size_bytes`, and `text`.